Before Claude Cowork can draft a product requirements document (PRD) from a team's own material, it needs to know where that material is and where the result should go. One folder on the user's machine answers both. The user gathers the organization's template and a recent PRD with the right depth, adds research notes if there are any (they are optional), and points Cowork there. This step is called setting the working folder: Cowork reads its inputs from it and saves the new PRD into it.